**Q: With Claude Desktop's built-in browser policy on `block`, I assumed a page's images and scripts were filtered too. What did the December 24 release do?**

It took them out of that policy's scope. In Claude Desktop v20.3155.1 (2026-12-24), the `builtinBrowserDefaultDomainPolicy` managed key under `block` was changed to limit which sites Claude opens and which frames a page loads, not a page's images, styles and scripts.

A later release adjusted `block` again. In v20.12914.0 (2026-12-31), sites in `builtinBrowserAllowedDomains` began to open for Claude even if `allowedEgressHosts` left them out. Where `allowedEgressHosts` lists hosts, those pages load pictures, files, and frames only from addresses that you allow.